Kenji runs marketing for a kitchenware brand. Each week he looks at online store listings, short videos and discussion threads about his products, and he would like that information as orderly records. His question is whether one tool reaches all of the big sites that he follows.

The Bright Data plugin for Claude Code extracts structured data from 40+ major websites. Its marketplace listing names Amazon, LinkedIn, Instagram, TikTok, YouTube, Facebook and Reddit among them, and says that there are more. For Kenji, that list includes a shopping site, video platforms and a discussion site. To pull data from a supported platform, he writes a prompt in Claude Code, such as "Get the product details from this Amazon URL" or "Extract the Instagram profile data for @natgeo".